**Must I write my generated notes to a temp file before uploading them to Claude from Rust? Seems wasteful.**

No temp file is needed. The Anthropic Rust SDK (in beta) has an `Upload` type that describes a file to send, and it can be built from memory with `Upload::from_bytes()`, which takes the content and a file name. When the data is already on disk, use `Upload::from_path()`, which is async and needs `.await?`. Both forms accept `content_type()`, and both are sent through `client.files().upload()`:

```rust
// In-memory content:
let upload = Upload::from_bytes("Crabs walk sideways.", "notes.txt").content_type("text/plain");

// A file on disk:
let upload = Upload::from_path("report.pdf")
    .await?
    .content_type("application/pdf");

let file = client.files().upload(upload).await?;
```